Hana maintains a dashboard that counts why automated Claude runs fail. She groups failures by the exception's subtype, and a confusing share of them are labeled "success".

In the Python Agent SDK, a refusal (the model declining to respond) and a failed final API request both usually arrive as a `ResultError` with subtype `"success"`. The subtype alone therefore cannot separate them. Hana's handler should check `stop_reason` in `e.data` first, then `terminal_reason`, and use the subtype only when `terminal_reason` is empty. Catching `ResultError` requires Python Agent SDK 0.2.140 or later.

```python
import asyncio
from claude_agent_sdk import query, ResultError

async def main():
    try:
        async for message in query(prompt="Hello"):
            print(message)
    except ResultError as e:
        if e.data.get("stop_reason") == "refusal":
            print(f"Model declined to respond: {e}")
        elif e.terminal_reason == "api_error":
            print(f"API request failed: {e}")
        else:
            print(e.terminal_reason or e.subtype)

asyncio.run(main())
```